A museum audio-guide chatbot is being upgraded to Claude Mythos 5.1. Its developer has plenty of reasoning-rich recordings from the model it used before and plans to test the upgrade with them.

If that earlier model lacks preserved thinking, the test cannot fail, which makes it useless. On Claude Mythos 5.1, a `thinking` block's `signature` records the `system` prompt, the `tools` and all prior messages, and the Claude API verifies that record on replay. A mismatch is a prefix break. A block minted by a model without preserved thinking carries no conversation record, so there is nothing to verify and no prefix break can ever appear, however much the app rewrites its history.

The developer needs fresh conversations captured on Claude Mythos 5.1 itself. The replay script `drop_block_probe.py` prints the model ids in a capture, and those ids confirm where the blocks came from.